# Troubleshooting: an Owner can't enable the Claude Enterprise Analytics API

**Symptom.** You hold the Owner role in a Claude Enterprise organization on usage-based billing. You can see analytics and adjust spend controls, but you can't turn on the Analytics API or create a key for it.

**Cause.** This is how the roles are divided. Owners and Primary Owners both have access to all analytics and can both change spend controls. Turning on the Analytics API and creating its key are reserved for the Primary Owner.

**Fix.** Ask your Primary Owner to turn the API on and create the key. It helps to tell them what the API is for: it delivers your organization's analytics to your own tools as data. That includes each member's activity by day. It also includes usage and cost broken down by day, product, model, or group, and that part is in beta.

**What you can do while you wait.** Your role already covers other ways to answer many spend questions:

- The **Analytics dashboard** in your Claude Enterprise account presents usage and spend for the organization. For a question such as "how much did we spend this quarter, and on which models?", it gives total spend and spend by model for a month, a quarter, or a year.
- **Analytics chat** takes a question about the same analytics, typed in plain language, and replies with a chart and a short summary.

If the goal was only to read a number or see a chart, these two may settle it. The Analytics API is the route for moving the data into another tool.